**The `DOCUMENTS` variable in a support chatbot test case**

`DOCUMENTS` is one of two variables, alongside `QUESTION`, in the customer support chatbot prompt template used by the Claude Cookbook Python recipe "Generate synthetic test data for your prompt template". The plan written by `claude-sonnet-5-5` treats it as content supplied by the company or a developer, probably drawn from a knowledge base, CMS or database and inserted by a retrieval system or static config. A realistic value runs several hundred words, uses headings or Q&A format, keeps a neutral, professional tone, and gives concrete details: timeframes, fees, conditions and contact info.